A university's research office uses Claude in Slack. The facilities department has a workspace in the same Enterprise Grid but never connected it to any Claude organization. Administrator Mei wants Claude to help in a lab-renovation channel that both workspaces share, and she needs to know who pays.

Claude Tag can reply in a Grid channel shared between a workspace paired to your Claude organization and an unpaired workspace. Two conditions must hold:

- The app is installed for the entire Slack organization.
- The enable switch at the top of the **General** tab on the organization's **Slack** page (**Claude's access > Channels > Slack**) is on.

Claude then uses the access and settings on that **Slack** page, and the work bills to Mei's Claude organization. A reply isn't guaranteed: where guest access is at its default **Restrict**, the guest check can refuse it, and Claude also checks which workspaces the sender belongs to.